Back from a long off-season, a ski-resort concierge app restarts its renewal job and finds that one resort's Claude credentials are refused with `invalid_grant`. Anthropic support confirms that the resort's organization isn't suspended, and the other resorts renew normally. The developer hopes to repair this without contacting the resort.

The resort has to take part. The app uses Linked billing in Claude Platform OAuth (a Beta Service), where a connection ties a customer's Claude organization to one of the app's user profiles. With suspension and an app-wide cause ruled out, `invalid_grant` usually means that the refresh token expired or was already used, that the connection ended, or that its workspace was archived. The response doesn't say which, and the remedy is the same for each: stop sending that refresh token to `auth.claude.com` and link the customer again. The code exchange during linking returns the customer's OAuth tokens.